Claude Code is the agentic coding tool that Anthropic launched in 2025, and it lets Claude interact directly with a codebase. It contained Anthropic's own version of an agent harness, made up of the loop, tool execution, subagents, context management and rich capabilities that made it an effective agent. According to Anthropic's Applied AI team, developers wanted similar harness machinery for their own agents across various domains.